**Identity providers for Claude apps gateway**

Claude apps gateway, the private endpoint through which Claude Code sessions reach Claude models, signs users in against a corporate identity provider (IdP) using OpenID Connect (OIDC). The AWS example deployment picks Okta to illustrate this step. Okta is only the example there, not a requirement: any OIDC-compliant IdP works with the gateway. Setup details vary from one provider to another, so the provider-specific configuration has to match the IdP you use.